**Q: For a quick one-off lookup inside an MCP tool, a plain `requests.get` should be fine, shouldn't it?**

Not by the Python MCP server guide in Anthropic's mcp-builder skill (anthropics/skills repository). It says always to use async/await for network requests and I/O operations, and it labels a synchronous `requests.get(...)` call as bad because the call blocks. The good pattern is an `async def` function that opens `httpx.AsyncClient()` and awaits the request:

```python
# Good: Async network request
async def fetch_data(resource_id: str) -> dict:
    async with httpx.AsyncClient() as client:
        response = await client.get(f"{API_URL}/resource/{resource_id}")
        response.raise_for_status()
        return response.json()

# Bad: Synchronous request
def fetch_data(resource_id: str) -> dict:
    response = requests.get(f"{API_URL}/resource/{resource_id}")  # Blocks
    return response.json()
```